**Dumping every message of a Ruby tool run for inspection**

While debugging a Claude agent in Ruby, it helps to see the content of each message the loop produced, including the ones that requested tools. Two lines do it:

```ruby
all_messages = runner.run_until_finished
all_messages.each { |msg| puts msg.content }
```

The `runner` here comes from the beta method `client.beta.messages.tool_runner`, called with `model: Anthropic::Model::CLAUDE_OPUS_5_6`, `max_tokens: 1024`, a `messages:` array, and `tools: [GetWeather.new, CalculateSum.new]`. Those entries are objects instantiated from tool classes built on `Anthropic::BaseTool`.